**Q: I handle regulatory work for several clients at once. Does Anthropic's legal plugin have anything for keeping those engagements apart?**

Yes. The regulatory-legal plugin in Anthropic's claude-for-legal GitHub repository includes a skill called matter-workspace. A matter workspace holds the context of one client or engagement and keeps it separate from every other, and the skill manages those workspaces: it can create, list, switch or close them, or detach from the active one. Its description names two situations for using it. One is working across multiple clients or matters, where one engagement's context has to stay apart from another's. The other is when a substantive skill needs to know which matter it is working in.